# Style guide: wording an Inference hooks denial

When the AI security server of a Claude Enterprise organization rejects a prompt through Inference hooks, the user reads a blocked-by-policy message that has two authors. Knowing who writes which part avoids repetition and gaps.

| Order | Part | Author | Scope |
|---|---|---|---|
| First | Value of `deny_reason` in the verdict | The AI security server | This request |
| Second | Standing message | Administrators | Every denial |

**Put the specifics in `deny_reason`.** It is supplied per request, so it is the place to say why this prompt was refused.

**Put the next step in the standing message.** Typical content is whom to contact or where to request an exception. Leaving it unconfigured is allowed; a built-in default then points the user to the administrators.

**Say accurately what happened.** A `deny` verdict rejects the request, and the model never sees it. The organization's Activity Feed also gets a record of each denial. No such message appears when the server answers `{"action": "allow"}`, because inference simply continues.

**Don't claim that the message was deleted.** Wording like "your message has been removed" would be wrong on claude.ai, where a blocked message stays in the conversation. Prompts and responses are stored by the Claude product under its own data retention rules, regardless of whether hooks are enabled.

**Don't imply that the hooks system holds the text.** It has no copy of prompt or response content. What it stores is the hook configuration and activity metadata such as verdicts, timestamps and request identifiers.